Two ground rules apply to Security posture detection in a security information and event management (SIEM) system: fire on stored activities, and deduplicate by `id`. The first means that an alert is triggered by an activity you hold, never by one that is missing, because a missing activity may be late or may reflect a change that the Compliance API Activity Feed does not record. The second means that any rule that counts activities removes repeated `id` values before it counts.